# Reference note: delete operations and ID fields in the Anthropic SDK for Rust

Across several December 2026 releases, the Anthropic SDK for Rust moved its delete responses away from a generic `id` toward resource-named ID fields, which are fields whose name states the kind of resource. The releases differed in how strict they were.

| Version | Date | Change to delete responses |
|---|---|---|
| 0.2.0 | 2026-12-16 | `BetaDeletedTelemetryDestination` got `telemetry_destination_id` instead of `id` (breaking) |
| 0.3.0 | 2026-12-18 | Claude Tag delete responses gained resource-named ID fields, and `id` was deprecated |
| 0.4.0 | 2026-12-21 | More delete responses gained resource-named ID fields, and `id` was deprecated |

The telemetry change belonged to a larger cleanup. Version 0.2.0 added telemetry destinations outside beta and gave the beta resource the same fields as the generally available API. The beta resource stopped sending a beta value by default, and `last_error`, `last_error_at` and `last_success_at` moved from directly under `delivery_health` to `delivery_health.traces`.

One delete operation disappeared altogether. Version 0.4.0 removed the endpoint that deletes Admin API keys, so administrative code that called it through the SDK has to drop that call when upgrading.

New resources and operations arrived alongside these changes. Version 0.4.0 added support for Academy enrollments. Version 0.5.0 (2026-12-22) added creating and renaming Claude Tag Bundles, as well as support for Claude Tag Bundle credentials and domains.